**Plugins API rate limit**

The Plugins API in the Claude API, available to Claude Enterprise organizations, applies a limit of 300 requests per minute that all of its `GET` requests and validation requests share. List Plugin Marketplaces (`GET /v1/organizations/plugin_marketplaces`) is one of the calls counted against it. The count is kept for the organization in which the key was created. When a key has no organization of its own, the parent organization's allowance is the one used.